The MCP Registry, the official registry of Model Context Protocol (MCP) servers, is a community-supported project in preview, and its capacity for active moderation is limited. For more in-depth moderation it largely relies on two other layers. Upstream are the package registries, like NPM, PyPI, and Docker. Downstream are the subregistries, like the GitHub MCP Registry. Consumers of the official registry itself should assume minimal-to-no moderation.